The `alg` check is a step in manually verifying a Sign in with Claude (beta) ID token. The header's `alg`, which names the signing algorithm, must equal the **ID token signing algorithm** shown on the app's **Settings** tab in the Claude Console, and any other value is rejected. One exception applies: during an algorithm switch, accept both ES256 and RS256.